How much monthly Claude API credit a subscription brings ranges from nothing to $500 USD, depending on the plan. Nothing comes with Free, Pro, or Enterprise. A $100 USD credit belongs to Claude Max, and a $200 USD credit to Claude Ultra. The top of the range, a pooled amount of up to $500 USD, is available on Claude Team.